**I pictured thinking-block cleanup as something the Claude API does later, in the background, unlike clearing tool output. Do the two work on different schedules?**

No, they share the same timing. Context editing has two kinds of edit, tool use clearing (`clear_tool_uses_20250919`) and thinking clearing (`clear_thinking_20251015`), and both are applied in real time. The API makes the edit server-side before the prompt reaches Claude.

That real-time handling is part of the feature's data handling terms: context editing is eligible for zero data retention (ZDR), with restrictions for Covered Models, and it is not eligible for HIPAA. The terms apply to `/v1/messages` requests with `context_management`. Context editing is in beta on every model, so those requests need the beta header `context-management-2025-06-27`.